A journalist writing about whether software will replace human specialists wants a quotation from an executive whose company employs many of them. Joel Hron, CTO at Thomson Reuters, addressed the question in Anthropic's case study on his company's use of Claude. "We combine real expert human knowledge with advanced technology," he said.

Hron then explained the division of roles. Thomson Reuters has experts across many different domains who generate content and workflows. The technology carries their work to users: "For us, AI is a tool to facilitate the distribution of that expertise through our software." In Hron's account, the experts are the origin of the knowledge and AI is the means of distributing it. The journalist should attribute this view to Hron, speaking for Thomson Reuters.